**What's the difference between a "client tool" and a server tool, and can Claude use both at once?**

A client tool is one your own code runs; a server tool such as `web_search` is run by the API. Claude can call both in the same group of parallel tool calls. When it does, the Claude Messages API holds off on the server tool and returns `stop_reason: "tool_use"` so that you can run the client tools first.

The deferred call appears as a `server_tool_use` or `mcp_tool_use` block with no result block, and that absence is the only sign it is waiting. One exception: with programmatic tool calling, the same shape means code in the `code_execution` tool has already started and is paused for your results.